**Q: We have a mix of Ubuntu, Fedora and Arch machines on the team. Which package do I install on each one to get clangd for the clangd-lsp Claude Code plugin?**

The package name changes with the distribution. The README of clangd-lsp, Anthropic's plugin that gives Claude Code the C/C++ language server clangd, lists these Linux commands:

```bash
# Ubuntu/Debian
sudo apt install clangd

# Fedora
sudo dnf install clang-tools-extra

# Arch Linux
sudo pacman -S clang
```

Only Ubuntu and Debian use a package called `clangd`, installed with `apt`. Your Fedora machines need `clang-tools-extra` through `dnf`, and the Arch Linux ones need `clang` through `pacman`. All three commands run with `sudo`.